**Why do my debug logs print `[Array]` where the messages should be?**

*On Bun, the Claude client's debug output shows `messages` as `[Array]`. I tried pino and lost the headers and bodies altogether. Is the SDK broken?*

Both results are expected. At the `'debug'` log level, the Anthropic TypeScript SDK (`@anthropic-ai/sdk`) logs HTTP requests and responses, but how much of them you see depends on the logger that prints them.

The default logger, `globalThis.console`, prints headers and bodies. Node.js and Bun shorten nested values in that output, which is why the `messages` parameter appears as `[Array]`.

Some loggers, pino among them, print only the message text. With those you get the log line and no headers or bodies, so switching to pino shows less request detail than the default logger does.